grow-pipeline, a skill in Anthropic's Small Business plugin, has a gate on changes to the owner's CRM (customer relationship management system) during its logging step. The gate has four rules. CRM writes must be approved. The creation of a contact is announced before it happens. Deal stage and deal amount are proposed to the owner and never written. Nothing is ever deleted.